**Which environment variables do I have to set for the Zoom Cobrowse SDK?**

Two are required. The Cobrowse SDK skill in the Zoom plugin for Claude (`partner-built/zoom-plugin` in the `anthropics/knowledge-work-plugins` repository) lists them among its standard `.env` keys, the name-and-value settings that an app keeps in a `.env` file:

- `ZOOM_SDK_KEY` is used for SDK identity.
- `ZOOM_SDK_SECRET` is used for SDK auth signing.

```
ZOOM_SDK_KEY=your_sdk_key
ZOOM_SDK_SECRET=your_sdk_secret
```

The values above are placeholders. A third standard key, `COBROWSE_BASE_URL`, appears in the same list, but the skill marks it as optional. The skill also says to keep `ZOOM_SDK_SECRET` server-side.